December 7, 2026 is the dividing date for whether purchased pay-as-you-go credits on a paid Claude plan expire. Anything bought earlier has no expiration. Purchases made on that date or later generally last 12 months from the day of purchase, after which the unused portion is taken off the balance, and it makes no difference whether they came from a one-time purchase, a usage bundle, or auto-reload. This is the expiration rule for Claude usage credits; certain countries may have different dates, as described in the Consumer Credit Terms.